**Q: Zoom RTMS heartbeats only come over the signaling connection, correct?**

No. Both connections send them. According to the RTMS lifecycle guide in the partner-built Zoom plugin from anthropics/knowledge-work-plugins, a keep-alive request is `msg_type: 12`, and it shows up on the signaling WebSocket and on the media WebSocket. The client answers on whichever socket received the request, with `msg_type: 13` and the same `timestamp` that the request carried. Each socket's message handler therefore needs its own case 12. The media version looks like this:

```javascript
case 12:  // Keep alive
  mediaWs.send(JSON.stringify({
    msg_type: 13,
    timestamp: msg.timestamp
  }));
  break;
```

The signaling handler is the same apart from calling `signalingWs.send`.